**Decision guide: how much steering does the advisor tool need?**

Claude's advisor tool is a beta Messages API feature (type `advisor_20260301`, header `advisor-tool-2026-03-01`). It gives a lower-cost executor model access to a higher-intelligence advisor model. The executor decides when to ask, and the amount of prompting worth adding depends on the workload.

**Research tasks.** Begin with no extra prompting. The tool's built-in description already nudges the executor to consult the advisor early in complex work and again when trouble appears, and for research that is typically sufficient.

**Coding tasks.** Add steering, because an unsteered executor tends to under-call here. To get consistent timing and around two or three calls per task, place Anthropic's suggested timing block at the front of the executor's system prompt, with the advice-handling block directly beneath it. Other mentions of the advisor go later. For a Claude Haiku 4.5 executor on mainly coding or write tasks, an alternative block takes the place of those two.

**Choosing call timing.** The goal on coding and agent work is fewer tool calls and a shorter conversation, which is how quality rises at similar cost. An early call, made after several exploratory reads, serves that goal. Difficult tasks also merit a final call once written files and test output are visible in the transcript.

**Deciding when the executor may deviate.** The advice-handling block sets these rules:

| Situation | Executor's response |
| --- | --- |
| A recommended step fails empirically | Adapt |
| A primary source contradicts a specific claim | Adapt |
| The executor's own test passes | Do not count this as evidence against the advice |
| Data already retrieved points away from the advice | Raise the conflict in one more advisor call |

That reconcile call costs less than committing to the wrong branch.